Ravi's company already runs an internal search service that indexes its multi-million-line repository. Yet when he asks Claude where refunds are calculated, it opens file after file, and he ends up running the search himself and pasting the results into the session.

Claude Code can use that index through an MCP server. If an organization already runs a code search or RAG (retrieval-augmented generation) index over its repository, it can expose the index as an MCP tool, and Claude then queries it instead of reading files directly. That matters in a large codebase, where file reads unrelated to the task fill the context window and cost tokens.

The recommendation applies when such an index already exists, as it does at Ravi's company. Along with skills and plugins, MCP servers are one of the on-demand mechanisms for taking reference content out of always-loaded CLAUDE.md files.